**Q: Can I tell whether someone uses Claude more in Excel than in Word, or is Office usage lumped together?**

It is split by product. The Claude API's List User Activity endpoint (`GET /v1/organizations/analytics/users`, Claude Enterprise plan, `read:analytics` scope) returns Office Agent activity in `office_metrics`, which holds four objects: `excel`, `outlook`, `powerpoint` and `word`. The example response gives each one an identical set of six fields: `message_count`, `distinct_session_count`, `connectors_used_count`, `distinct_connectors_used_count`, `skills_used_count` and `distinct_skills_used_count`. For your comparison, read `office_metrics.excel.message_count` against `office_metrics.word.message_count` on that user's row.